**Cleaning up when a Managed Agents run is finished**

Once an agent's work is done, two resources from the run remain to be put away: the session and its environment. In Claude Managed Agents (beta) with the Python SDK, cleanup begins by waiting until the session's status is idle. After that, each resource is archived by ID, session first, using the `archive` method under `client.beta.sessions` and `client.beta.environments`.

```python
# session is idle; client, session and env come from earlier in the run
client.beta.sessions.archive(session.id, betas=["managed-agents-2026-04-01"])
client.beta.environments.archive(env.id, betas=["managed-agents-2026-04-01"])
```